**Session join hangs with no callbacks in the Zoom Video SDK for Windows**

The symptom looks like this: a call to `joinSession()` seems fine, yet neither `onSessionJoin()` nor `onError()` ever runs and the join hangs. The explanation lies in how the Zoom Video SDK for Windows delivers events, since it uses Windows messages to carry its callbacks, and an application that never processes those messages never receives them. According to the Zoom plugin's video-sdk/windows skill, the #1 cause of such hangs is a missing Windows message pump.